The compaction request in keep-tail compaction (beta) is a Claude Messages API call containing just the older messages and a `compaction` field. Here a recipe-app conversation has two turns, and only the first is sent to be summarized:

```json
{
  "model": "claude-opus-5-6",
  "max_tokens": 16000,
  "messages": [
    {
      "role": "user",
      "content": "I am building a recipe app. Help me name the main entities in the data model."
    },
    {
      "role": "assistant",
      "content": "Start with Recipe, Ingredient, and Step. Add a RecipeIngredient entry that holds the quantity and unit for each ingredient in a recipe."
    }
  ],
  "compaction": { "type": "summarize" }
}
```

This request needs the `compact-2026-09-04` beta header, and so does the follow-up request that sends the returned block with the kept turn.